**Letting users run Code sessions on SSH hosts**

An administrator who wants users of Claude Desktop on third-party (3P) to run Claude Code on remote machines first checks that the organization's kind of inference credential works on a remote host. Next comes preparation of the hosts and of the devices, each of which needs the OpenSSH client (Windows devices must meet additional requirements). The last step enables SSH remote sessions: listing trusted hosts, and no others, in the managed configuration under `sshHostAllowlist`. While Code is enabled, that key is found under **Code surface** in the in-app configuration window. Claude Desktop must be 1.40609.0 or later.